Fatima, an identity engineer at a hotel group, finds `interactive` and `managed` in a role's permission export. Her reporting tool files them under "unknown", because it expected connector rows to concern tool access alone.

Both values are legitimate in the Claude API's List RBAC Role Permissions endpoint, `GET /v1/organizations/rbac_roles/{rbac_role_id}/permissions`. Two resource types are broader than a single tool or scope: `connector`, identified by `connector_id`, and `all_connectors`, which has no identifier. Grants on either can carry any of three kinds of `action`:

- a tool-access action: `use` or `always_allow`
- the scope action: `grant`, which concerns the OAuth scopes a role may receive when tokens are minted for a connector
- an authentication-method action: `interactive` or `managed`

Fatima adds all five values to her tool for these two resource types. Only Claude Enterprise organizations have the RBAC Roles API.